A customer support specialist remembered that someone had explained the refund exception last spring, but she could not recall whether it was in a chat, a reply chain, or an attached document. Slack's AI-Powered Search is meant for this. According to Anthropic's customer case study on Slack, the feature is enhanced by Claude models and lets Slack users ask questions in natural language, meaning ordinary sentences. It searches for relevant information across all content: conversations, threads, and files. Because all three are covered, she did not need to remember where the explanation lived before asking. She could type her question as she would say it aloud. The case study says the search results locate relevant content and deliver clear, rapid results.